**Q: How many kinds of tools can Anthropic's marketing plugin connect to, and how does it refer to them?**

There are eight connector categories. The marketing plugin in the GitHub repository anthropics/knowledge-work-plugins gives each one a placeholder, a label beginning with two tildes that stands for whatever tool the user connects in that category:

- Chat: `~~chat`
- Design: `~~design`
- Marketing automation: `~~marketing automation`
- Product analytics: `~~product analytics`
- Knowledge base: `~~knowledge base`
- SEO: `~~SEO`
- Email marketing: `~~email marketing`
- Marketing analytics: `~~marketing analytics`

The plugin's `CONNECTORS.md` lists these eight in a table that also shows, for each category, the included MCP servers and some other options.